The `compliance-check` skill in Anthropic's Legal Productivity Plugin says that under GDPR (the General Data Protection Regulation) a lawful basis must be identified and documented for each processing activity. It names six bases: consent, contract, legitimate interest, legal obligation, vital interest and public task. The skill lists a related duty for in-house legal teams as well, which is maintaining Article 30 records of processing activities.